Everything can check out and the status can still be wrong. Say a platform on the Claude API has heard from its customer that Anthropic approved the zero data retention (ZDR) application, asked about the linked organization, and verified its own setup, yet `data_retention_exemption.status` on the user profile isn't `active`. One step remains: asking the account team to have Anthropic check that user profile. Meanwhile the customer's requests stay in the workspace with 30-day retention.